PR Steward, the Claude Code agent that works on GitHub pull requests you open, has a default for the optional findings that Code Review leaves on a pull request. It replies to the finding and resolves the thread. It doesn't push commits for these findings alone. The default applies when you give no instructions, and it describes what PR Steward aims to do.